A museum's exhibit-guide chatbot is moving to Microsoft Foundry, and the team also wants to upgrade visitors' open conversations from Claude Opus 5 to Claude Fable 5.1. An engineer has drafted platform-specific code that strips old reasoning from the history, because an older compatibility note named only certain platforms.

With preserved thinking, a model's earlier reasoning travels in `thinking` blocks that the client replays, and model switches work the same way on every platform. If one model reads another model's blocks, it reads them on every platform that offers both models, including Amazon Bedrock and Microsoft Foundry. Lists that limit this to named platforms are out of date. Since Claude Fable 5.1 reads Claude Opus 5's thinking, the team can drop the stripping code wherever both models are offered. The account rules for thinking blocks still apply and need a separate review.